An IT helpdesk agent with many tools has `defer_loading` set directly on its computer use entry in `tools`. The developer is moving from `computer_20251124` to the new version and plans to copy that setting across at the same level.

On the `computer_toolset_20260801` toolset, the option lives somewhere else. One toolset entry gives Claude 17 member tools, such as `screenshot`, `left_click`, `type` and `zoom`, and per-member settings go in the entry's `configs` object. During migration, any `defer_loading` must move from the entry itself into `configs`.

The value has to be the same on every enabled member. The developer cannot give `left_click` one value and `screenshot` another. If zoom is left at its default, it is enabled and needs the same value as the others. This move is part of removing options that toolset entries don't support, and it ships together with the other migration changes.